Benchmarks, in Anthropic's July 24, 2026 article on choosing a Claude model, are sets of pre-determined tasks or scenarios with known solutions, often for a specific domain. Anthropic says they can be helpful directional guides across model classes and providers. The challenge is saturation, in which powerful models such as Opus and Fable can solve almost all of the questions on a test. In those cases Anthropic recommends using the models on real workloads or testing them with the organization's own evaluations. These are typically a curated set of problems drawn from production, including difficult tasks where current tools fall short, with success criteria the team defines.